# What `workspace_id` names depends on where Claude runs

In the Anthropic Terraform provider, the `workspace_id` argument of the provider block has a different job on each cloud platform. Knowing the platform is the first step in reading it correctly.

On Claude Platform on AWS and on Claude Models on Google Cloud (Anthropic managed), `workspace_id` stands in for `organization_id` and names the workspace that the provider acts in. Two rules come with it. The workspace has to exist before you run `terraform plan`. The argument also isn't an access boundary: your cloud's IAM determines what your cloud credentials can reach, whatever value `workspace_id` holds.

Claude Managed Agents on Amazon Bedrock gives the argument another meaning. There, `workspace_id` names an Amazon Bedrock project, and the platform has its own three resource types, each usable with its data sources:

| Resource | Effect of `terraform destroy` | Deletion protection |
| --- | --- | --- |
| `anthropic_beta_bedrock_agent` | Archives the agent permanently | Yes |
| `anthropic_beta_bedrock_memory_store` | Deletes the store | Yes |
| `anthropic_beta_bedrock_memory` | Deletes the memory | Not listed |

The last column refers to `deletion_protection`, a resource argument that makes the provider stop with an error instead of destroying or replacing the resource. Wherever the argument exists, its default is `true`, so a resource is protected until someone turns it off. That default reaches resources that you import and resources that an earlier provider build created. Outside Bedrock, types such as `anthropic_workspace`, `anthropic_service_account`, `anthropic_federation_rule` and `anthropic_skill` have the same argument, and each type's page on the Terraform Registry shows whether it is present.